`devexpress-blazor-combobox`, a skill included in the DevExpress Blazor Components plugin from the Claude marketplace, builds and configures the DevExpress Blazor ComboBox. That component, `DxComboBox`, is a drop-down/select editor for Blazor Server, WebAssembly and Hybrid apps. The skill is used for data binding, whether sync or async, and for searching and filtering.